**Tooling for Claude Code champions**

A Claude Code champion who wants preparation done against an actual repository, while keeping the final say over what is used, can turn to a plugin made for that role. It offers commands and routines, and it brings two things that the Claude Code docs do not contain: its own steps of AI adoption and a set of plays. Its foundation is the public Claude Code champion kit. This plugin is Champion Kit, listed under the identifier `champion-kit`.